A museum membership coordinator is testing Claude on last year's renewal data, which she already analyzed by hand. Some answers match her report and some don't, and she isn't sure what to do with the misses.

The delegation diligence loop from Claude Academy's Claude 101 course, a way of testing AI on a dataset whose results you know, handles them like this. Check every response against what you know to be true and jot down the gaps. Then try adding description, meaning clearer communication of what you want. If the extra description fixes a gap, include that information in future prompts for the task. Other gaps are legitimate capability limits of the AI.

The coordinator keeps two lists. One holds details to add to next year's prompt. The other holds capability gaps, which can change what she chooses to delegate to Claude.